**Q: I've wired up plenty of tool integrations. For Qlik MCP in Claude, the tool names all start with `qlik_`, correct? Which ones handle apps and dashboards?**

Correct: the tools shown on the Qlik listing in the Claude Marketplace carry the `qlik_` prefix. Qlik MCP is the integration that connects Claude to a Qlik Cloud tenant. Its tools for apps and dashboards include these:

```
qlik_create_app
qlik_describe_app
qlik_cancel_app_reload
qlik_create_sheet
qlik_add_chart
qlik_add_filter
qlik_clear_selections
qlik_describe_exclusion
```

Three of the names refer to apps: creating one, describing one and cancelling an app reload. The other five refer to sheets, charts, filters, selections and exclusions. After the prefix, each of these names starts with a verb such as `create`, `add` or `describe`.